**Malformed request body: does it ever leave Google?**

*Curious about the order of checks. If my JSON is wrong but my login is fine, who looks at what when I call Claude Models on Google Cloud (Anthropic managed)?*

Every request lands first on Google Cloud's gateway at `claude.googleapis.com`, which handles access in three steps:

1. It checks your Google Cloud credentials.
2. It confirms that the caller holds the IAM permission, Google Cloud's access grant, that this particular request needs. A missing permission gets an HTTP 403 error from Google Cloud.
3. It forwards the request to Anthropic.

Validating the request is Anthropic's job, and that happens after the forwarding step. With working credentials and the right permission, your request passes the gateway and reaches Anthropic, which validates it there.